**`the server answered 535` compared with `the server offers no sign-in form this sender can use`**

Both messages are mail sign-in errors on a self-hosted Claude Managed Agents server, but they're fixed in different places. `the server answered 535` calls for correcting `mail.username` or the password, which comes from `CMA_MAIL__PASSWORD`. `the server offers no sign-in form this sender can use` calls for a change on the mail server, where you turn on `PLAIN` or `LOGIN` sign-in. Look for either in the server log or the output of `check-mail`, and restart the Managed Agents server after the fix.